Bucket or no bucket, one step comes before relying on Zero Data Retention (ZDR) for Claude Opus 5.6 on Claude Models on Google Cloud (Google managed): getting the Anthropic account team to confirm it. An eligible customer can obtain ZDR for that model on that platform while owning no bucket. A customer that has one might find that Claude Opus 5.6 data isn't written to it by Enterprise Frontier Safeguards (EFS), the beta offering involved.